A tech lead named Marcus set up a formatting add-on for his whole team, committed the change, and announced that it was ready. An hour later two colleagues wrote back that Claude Code said the thing wasn't installed on their computers.

Marcus had used project scope, which is the right choice for a Claude Code plugin that everyone in a repository should have. Project scope writes an entry to `.claude/settings.json`, and you commit that file. The commit turns the plugin on for collaborators, but it doesn't download the plugin to their machines. Each collaborator also has to run `claude plugin install <name>@<marketplace> --scope project` once per clone. For Marcus's team, that is:

```bash
claude plugin install formatter@your-org --scope project
```

Since the step applies per clone, a colleague who keeps two clones of the repository runs it in both.